**Can I message one teammate in a Claude Code agent team myself? And if it fails, do I have to retype the whole thing?**

You can, and no retyping is needed. In the lead session, type `@name` followed by your message, where `name` is the teammate. Claude Code writes the text to that teammate's mailbox file. If the write fails, you see a notification:

```text
Couldn't write to @name's inbox — message not sent. Try again.
```

The teammate has received nothing at that point, but Claude Code leaves your text in the prompt box so you can send it again. A retry clears a failure caused by contention for the inbox lock. For failures that persist, check free disk space and your user's write access to `~/.claude/teams`.